**The kinds of maintenance work on a Claude Enterprise MCP tunnel, in order of urgency**

Maintenance of an MCP tunnel falls into a few categories, and two of them take precedence over the rest.

A leaked credential outranks everything. Respond to the leak before any other task, whether the tunnel is a current one or dates from the research preview.

The tunnel's origin is the next question. An existing tunnel in claude.ai is a research preview tunnel when its page has no **Connect tokens** section, or when it displays a **Beta** badge or **Beta token**. Its operators read the guidance on upgrading from research preview first.

Expiry tracking is the continuing work. The tunnel stack depends on a connect token, a server certificate and a certificate authority (CA), and the expiry of any one of them causes requests through the tunnel to fail. Each credential gets a reminder of its own.

Configuration work happens on demand. A new route or setting is deployed by applying a change. On Helm, an install that must run at the tunnel client limit also needs its rollout strategy changed.

Removal closes the list: a tunnel that you retire should be removed.

The instructions for these tasks depend on the deployment tool. Helm and Docker Compose have their own steps. Teams that deploy with Argo CD or `kubectl apply`, including Kustomize, use the Helm instructions wherever their tool has none of its own.